**I count five attestation actions in the Compliance API but only four activity IDs in our OCSF events. Did we lose one?**

Nothing is missing. In the OCSF (Open Cybersecurity Schema Framework) 1.6.0 mapping for `org_security_control_attestation_updated`, a Security posture activity, the five known `action` values share four Entity Management `activity_id` values:

- `attested` becomes `1` (Create).
- `changed` and `renewed` both become `3` (Update).
- `cleared` becomes `4` (Delete).
- `lapsed` becomes `11` (Deactivate).

The overlap at `3` explains your count. It is also why the mapping copies the original `action` unchanged into `unmapped.action`: that attribute separates a change from a renewal. Any value outside the five gets `99` (Other).